# Three ways inspection stops, and how each one ends

Inspection by Inference hooks, the Claude Enterprise feature that asks an organization's AI security server for allow or deny verdicts, can halt for three different reasons. They differ mainly in what brings inspection back.

**A circuit breaker trip** is involuntary and follows sustained failures from the server. It is the only one of the three that can end without an administrator, and only on one condition: no Inference hooks setting may change after the trip. Any edit, even rotating the signing secret, ends Anthropic's recovery checks, and someone must then turn **Enforce verdicts** back on after fixing the server. During the trip, the Activity Feed receives no per-request Inference hooks activities. The trip activity stands for the whole window, and an automatic recovery leaves no entry in any mode.

**Switching off Enforce verdicts** is a deliberate pause made on the Inference hooks settings page. All checks cease within about a minute and the server receives nothing further, though in-flight requests complete under the old setting. The page stays usable, which suits work on the server. Automatic recovery never applies here, so the pause holds until you reverse it.

**Switching off Allow for your organization**, in **Data and privacy** settings, goes further. Checks stop and the Inference hooks settings become unavailable until it is on again. Re-enabling it clears a tripped breaker and forces **Enforce verdicts** off, so inspection resumes only after that second switch is turned on.

| Cause | Can it end automatically? | Manual way back |
| --- | --- | --- |
| Breaker trip | Yes, if settings are unchanged | Fix server, turn **Enforce verdicts** on |
| **Enforce verdicts** off | No | Turn it on |
| **Allow for your organization** off | No | Turn it on, then **Enforce verdicts** |

Both switches preserve the endpoint configuration, custom headers and signing secret.